Kwame drives for a courier company, and his Saturday is crowded. His van's brakes are squealing, his back porch needs someone to rebuild the steps, and he promised his sister he would pick somewhere new for dinner. He would like one place to start on all three.

The listing for the Yelp plugin in the Claude marketplace describes this kind of day. It says: "Use it for everyday local needs, from finding a contractor or auto repair shop to discovering a restaurant and making plans." Kwame's errands line up with those examples: an auto repair shop for the brakes, a contractor for the steps, and a restaurant for the evening. Once he adds the plugin to Claude, he can search for each need and view results powered by Yelp.